The hardcoded credentials indicator in enterprise Agent Skill vetting flags API keys, tokens and passwords placed in a Skill's files or scripts. Its rating is High, because such secrets become visible in Git history and in the context window. The correct home for a credential is an environment variable or a secure credential store, and Skill content should never contain one.